**Q: A server's `name` in `mcp_servers` is just a label, so `localhost:8080` should be harmless, right?**

Not on Claude Opus 5.6 or Claude Sonnet 5.6. On those models, the MCP connector (beta) in the Messages API checks server names, and the colon in `localhost:8080` is an unsupported character. The request fails with a 400 and the error code `mcp_server_name_invalid`.

Choose a short name made of ASCII letters, digits, hyphens and underscores, and use the same value in the toolset's `mcp_server_name`:

```json
{"type": "url", "url": "https://example-server.modelcontextprotocol.io/sse", "name": "example-mcp"}
```

Conversations already under way need more care, since names in `mcp_tool_use` blocks that you send back are checked as well. To rename a server in a running conversation, follow the Claude Opus 5.6 migration guide or the Claude Sonnet 5.6 migration guide.